# Decision guide: which route gives a researcher the Claude model access they need?

Researchers sometimes assume that Anthropic's External Researcher Access Program is the entry point for every kind of model access. It actually supplies free API credits for the standard model suite, aimed at high-priority AI safety and alignment research. Other needs follow other routes.

| Need | Route | Part of the program? |
|---|---|---|
| Call Claude models through the API right away | Create a Claude Console account; no prior contact with Anthropic is required | No application needed |
| Use a retired model, meaning one that is no longer generally available | Submit the dedicated request form for retired models | No; standard API pricing applies |
| Finetune a Claude model | AWS Bedrock, where finetuning is in preview mode | No |
| Test a non-standard, nonpublic or experimental model | Reserved for a very limited number of pre-deployment testing partnerships | No |

**Retired models.** Anthropic supports API access only in special cases and only for certain retired models. The request form is at https://docs.google.com/forms/d/1O2Om9t4CQoLKHQew7XguQYKrPGS8-sCmK42KNXcwn3k/edit.

**Finetuning.** Anthropic does not currently offer finetuning access via an API of its own. The AWS Bedrock preview is where finetuning of Claude models is available, and the External Researcher Access Program does not cover it.

**Nonpublic models.** An approved application will not unlock them, because the testing partnerships that do have such access are separate arrangements. Anthropic continually evaluates its offerings and may consider expanding access to more models in the future.

A researcher whose project runs on the standard models can start immediately with a Console account and treat the program purely as a possible way to fund the usage.